Replacing the signing key is part of a self-hosted Claude Managed Agents upgrade for one group of operators: those who have ever rotated the deployment's encryption key because it might have leaked. The step has a fixed place in the procedure. It comes immediately after the database backup and ahead of starting the new release, and that timing is the same for Kubernetes and Docker Compose deployments.